`BetaManagedAgentsWebFetchToolConfigParams` and `BetaManagedAgentsWebSearchToolConfigParams` configure the two web tools, `web_fetch` and `web_search`, in the built-in toolset of Claude Managed Agents. With the Anthropic Java SDK's beta classes, building each with `.enabled(false)` and passing it to `.addConfig(...)` on `BetaManagedAgentsAgentToolset20260401Params.builder()` turns that tool off.

```java
var toolset = BetaManagedAgentsAgentToolset20260401Params.builder()
    .addConfig(BetaManagedAgentsWebFetchToolConfigParams.builder().enabled(false).build())
    .addConfig(BetaManagedAgentsWebSearchToolConfigParams.builder().enabled(false).build())
    .build();
```